A data analyst named Odile gave her notebook-cleanup helper in Claude Code a setting meant to skip every approval. She works in Manual mode herself, and the helper keeps prompting her anyway.

```yaml
---
name: notebook-cleaner
description: Tidies analysis scripts
permissionMode: bypassPermissions
---
```

When the main conversation is in `default` (Manual) or `dontAsk` mode, a custom subagent normally runs in the `permissionMode` it sets. In some cases it keeps the main conversation's mode instead. One is setting `bypassPermissions`, an exception that requires Claude Code v2.1.267 or later. Another is setting `auto` when auto mode isn't available to the subagent, for example because a settings file sets `disableAutoMode` or the subagent's model doesn't support auto mode.

Odile's helper hit the first case and stayed in `default`. Changing the value to `acceptEdits` would take effect and auto-accept file edits in her working directory.